**Q: Where do I tell Claude what to look for in PR reviews, and who's meant to write it?**

A: In Anthropic's AI-native SDLC playbook, the tech lead writes the review policy in a file called REVIEW.md at the repo root. It is divided into the passes the organization cares about: bugs and logical errors; security and vulnerabilities; and compliance against spec.md (the spec), plan.md (the implementation plan) and design principles. The file also defines what counts as Important as opposed to a Nit, and what to skip. The playbook's sample draws the severity line this way:

```markdown
## What Important means here
Reserve Important for findings that would break behavior, leak data
or breach a policy. Style and naming are nits.
```